**Our plugins live on a self-managed GitLab server. Can I just paste the project URL into claude.ai, or is there a step before that?**

There's one step first. An Owner of your claude.ai organization has to add a GitLab configuration for your host at **Organization settings > Git providers**. This configuration stores the access token that organization sync uses to read the plugin marketplace repository, and the same prerequisite holds for gitlab.com.

Two limits are worth knowing. GitLab configurations are in public beta, and they apply to plugin marketplace sync only. Create the token in GitLab, have the Owner add the configuration, and after that use **Sync from GitLab** with the project's HTTPS URL.